**Claude Code says `Model "Sonnet5" is not a recognized model id. Did you mean 'claude-sonnet-5'?` Did my request go out on some broken model?**

No request went out. This error means the string handed to a model switch isn't one Claude Code can use as a model, so Claude Code refused the switch before sending anything. Your session is still running on the model it had before.

You can see the message in three situations: when code sets a model through the Agent SDK `setModel()` method, when an app that runs the Claude Code CLI for you (the Desktop app, for example) makes the switch, or when you pick a model from a device connected through Remote Control.